Where does a webpage's text end up after Claude fetches it, and who else might keep a record? The fetched content is returned in the API response, so the calling application receives it. Independently of that, the publisher of the site might store request data, including the fetched URL and request metadata, as its own policies allow. Both points describe the data handling of `web_fetch`, the web fetch tool on Claude Platform.